**Which hosts receive a Claude Tag credential**

A credential that an admin enters for a custom HTTP API in Claude Tag never goes to arbitrary hosts. It is always tied to specific ones, which is why a bare `*` can't be entered as the host. The admin lists the API's host, such as `api.example.com`, and may put a wildcard in the leftmost label. This list is the **Allowed websites** field of the custom connector form, and hosts that aren't on it don't get the credential.